**Taking inventory of what an integration exposes**

An IT administrator keeps a catalog of what each integration can do. The finance team wants its Sequence billing data linked to Claude, so he needs the complete list of operations.

The Claude marketplace listing for the Sequence connector names 18 tools. Apart from `whoami`, all are "get" or "list" tools:

- Customers: `getCustomer`, `listCustomers`, `listCustomerAliases`
- Invoices: `getInvoice`, `listInvoices`, `getOutstandingInvoices`
- Billing schedules: `getBillingSchedule`, `listBillingSchedules`
- Products and prices: `getProduct`, `listProducts`, `listPrices`
- Credit notes: `getCreditNote`, `listCreditNotes`
- Revenue: `getInvoicedRevenue`, `getRevenueJournal`, `listRevenueJournals`, `getRevenueWaterfall`
- Other: `whoami`

The listing also carries the note "more tools are coming soon," so his catalog entry reflects the set as currently listed and may need updating.